Putting a spend decision into practice in Claude Enterprise involves one place for changing settings and another for reviewing results. An admin who wants to change the default model or set an effort cap, the limit on a role's effort level, does so in the organization settings. For the recurring review of spend, the admin works from the analytics dashboard.